**I built our usage estimates and token caps around Claude Opus 4.5. Will those numbers still be right for identical prompts on Claude Opus 5.6?**

They may come out too low. The same text can take more tokens on Claude Opus 5.6 than on Claude Opus 4.5, so leave room for higher counts in both your limits and your estimates. This also applies to Messages API code moving from Claude Opus 4.6 or Claude Opus 4.1. For a cost estimate, two changes pull in opposite directions: Claude Opus 5.6 costs less per token than those three models, while a given text can use more tokens. Account for both instead of only swapping in the new price.